A client who reads the finished initiation report should understand the company, the valuation and the risks. To that end the report aims to be comprehensive, professional, actionable and ready for publication, measured against institutional equity research from JPMorgan, Goldman Sachs and Morgan Stanley. That benchmark is a target set in the Task 5 reference of Anthropic's initiating-coverage skill, which presents Report Assembly as the culmination of Tasks 1-4. The README of the same repository, anthropics/financial-services, states that every output is staged for human sign-off.